**Worked example: a ledger block in `/math-proof:siege`**

The siege skill of the math-proof plugin tracks claims in a numbered ledger, each marked PROVED, REFUTED or OPEN. The ledger is never rewritten. At each plan step the judge sub-agent writes only the round's new lines to `DIR/round{r}_ledger_block.md` in the run directory, and they are appended verbatim and numbered for it.

Suppose the judge is planning round 3. Finished file `round2_q3` proved a lemma the attempt relies on, `round2_q1` refuted an approach, and entry 4 has turned out to be wrong. Query `round2_q2` was cut off part-way, and its `.partial.md` file sketches an argument for a useful bound. With placeholder wording, the block looks like this:

```
PROVED: one-sentence claim — round2_q3
REFUTED: one-sentence claim — round2_q1
OPEN: one-sentence claim — round2_q2
RETRACT 4: one-sentence reason entry 4 no longer stands
```

The stem after each dash is the locator, naming the result file. The plan brief asks for a line for every load-bearing claim the round settled or opened, a fresh line when a claim's status changes (the newest supersedes older ones), and a RETRACT line for anything known to be wrong. An explicit RETRACT naming its number is the only way to take entry 4 out of force.

The bound is entered as OPEN because a partial file supplies leads and establishes nothing by itself. One case differs. Had the partial file contained a complete written proof or refutation of the [GOAL] claim (the headline goal), or of an earlier, since-raised goal still covered by the audit rule, that proof would count as "in hand". The judge would write the settled [GOAL] line with the query's stem as locator, leaving the verify queries to decide.